Why did one sandbox definition never show up in the plan? A developer of a podcast-transcription service synced her whole `infra/` folder, and `staging-environment.yaml` was skipped.

When `ant apply` (Anthropic's `ant` CLI, 2.18.0 or later) walks a directory for Claude Managed Agents resources, it picks up a file that meets any one of these tests:

- It has a top-level `type:`.
- It sits directly in `agents/`, `environments/`, `memory_stores/`, `vaults/` or `deployments/`.
- Its filename is, or starts with, `agent`, `environment`, `memory_store` or `deployment`.

Any directory holding a `SKILL.md` also counts, as a skill.

The kind has to lead the filename. `agent.md` and `environment_staging.yaml` are recognized, while `staging-environment.yaml` is not. Renaming her file to `environment_staging.yaml`, or moving it directly into `environments/`, brings it into the walk.